**I'm curious how Claude puts together an email in Campaign Monitor. What tools does the plugin have for building a draft?**

The Campaign Monitor plugin for Claude groups them under one prefix, `draft_campaign_`. The set includes `draft_campaign_create`, `draft_campaign_get_branding`, `draft_campaign_get_email_summary`, `draft_campaign_update_global_styles`, `draft_campaign_update_section_style`, `draft_campaign_remove_block` and `draft_campaign_finalise_email`. Beyond those, four block types (button, image, social links and text) each have an add tool and a replace tool:

```
draft_campaign_add_button_block
draft_campaign_add_image_block
draft_campaign_add_social_links_block
draft_campaign_add_text_block
draft_campaign_replace_button_block
draft_campaign_replace_image_block
draft_campaign_replace_social_links_block
draft_campaign_replace_text_block
```

The finished email is saved as a draft for you to review and send in Campaign Monitor.